API version `2026-10-21`, the latest Claude API version, has a model condition on Amazon Bedrock. There it is available for Claude 4.7 and later models. For Claude models on Bedrock that are earlier than Claude 4.7, developers should not move to it and should keep the API version they use today.